`inference.credentials.azure.scope` (`CMA_INFERENCE__CREDENTIALS__AZURE__SCOPE`) is the scope for which a self-hosted Claude Managed Agents server requests Microsoft Entra ID tokens to send to a model gateway. It applies with `inference.provider: gateway`, has no default, and is required once `inference.credentials.supplier` is `azure`. Build the value from your gateway's app registration: use either its application ID URI or its application ID, and add `/.default`.

```yaml
inference:
  provider: gateway
  credentials:
    supplier: azure
    azure:
      scope: "<application-id-or-uri>/.default"
```

The tokens are issued to the server's own Azure identity.